"Where do the shell commands actually run?" asked a developer making a homework-grading tool for a programming course. Her agent needed to write student scripts to disk and execute them, and her prototype did this by starting throwaway containers by hand for every grading run.

Claude Managed Agents, Anthropic's hosted agent service, does that provisioning for her. Each run of an agent is called a session, and Anthropic provisions a sandboxed container per session. The agent's tools execute inside that container. She enables the prebuilt toolset `agent_toolset_20260401`, which includes `bash`, `read`, `write` and `edit`, and describes the sandbox in an environment config. When she starts a grading run with `sessions.create()`, that session has its container. The alternative is a `self_hosted` environment, in which the tools execute on the developer's own worker.